**Does a Claude plugin need a license? And if so, file or manifest field?**

That depends on whether you're publishing. A plugin loads without any license. Anthropic's directory, however, doesn't list a plugin until it has one, and validation blocks a submission that has neither form.

Either form satisfies the requirement. You can add a `LICENSE` file to the plugin folder, or you can set the `license` field in the manifest at `.claude-plugin/plugin.json`, as in this excerpt:

```json
{
  "name": "expense-reports",
  "license": "MIT"
}
```

You don't need both. The block applies only when the `LICENSE` file and the `license` field are both missing. Publishing in the directory also requires a README, so check for that before you submit.